**Q: I thought creating a dream in the Anthropic Python SDK always produces a brand-new memory store. Can it update my existing store instead?**

It can. Version 0.122.0 of the Anthropic Python SDK, released on 2026-08-13, added `output_behavior` to dream creation. That setting chooses between two results: creating a new memory store, or updating the input store in place. Dreaming itself arrived about a month earlier, in version 0.117.0 on 2026-07-16, and that same release added support for MCP Tunnels. If your installed SDK is 0.117.0 or newer but older than 0.122.0, it has dreaming support and predates `output_behavior`.